A materials chemist stored his database key last week. Today he asks for a search in a chat he shares with two labmates, and Claude proceeds as if there were no key.

When Claude doesn't use an API key saved for Claude Science (in beta, on paid Claude plans), the kind of chat is one thing to change. He should start a new chat that meets three conditions:

* It isn't shared.
* It isn't connected to his own compute, meaning a server, lab machine, or cluster he linked.
* It isn't in the new version of projects (beta).

His shared chat fails the first condition. He should also look at **Settings > Capabilities > Credentials**. If it shows **Needs update** next to the site, he has to save the key again.